After an acquisition, an HR software vendor owns two Claude API organizations. Its infrastructure engineer has been swapping logins between Terraform runs and wants one configuration to act as both.

Anthropic's Terraform provider supports several identities in a single configuration. Each extra identity gets a provider block of its own with an `alias`, the name by which other code selects it. A resource picks a block with `provider`, as in `provider = anthropic.research`, while a module picks one with `providers`:

```hcl
provider "anthropic" {
  organization_id = var.organization_id
}

provider "anthropic" {
  alias           = "research"
  organization_id = var.research_organization_id
  profile         = "research"
}

module "research" {
  source    = "./modules/research"
  providers = { anthropic = anthropic.research }
}
```

The first block takes whatever credential the environment provides. The second uses the profile from `ant auth login --profile research` and nothing else.